Lukas ran his key-registration script inside a Claude sandbox, and the call came back with HTTP 403. He suspects his API key and is about to generate a new one.

The response body identifies the cause, so he should look there first. When the Claude API's Create External Key endpoint, `POST /v1/organizations/external_keys`, returns status 403 with `error.details.error_code` set to `sandbox_egress_restricted`, the request came from a Claude sandbox with restricted network access. Such a sandbox is not allowed to make this request, which creates a CMEK external key config for the organization. This code points at where the request was sent from. Lukas has two ways forward: send the request from outside the sandbox, for example from his own terminal, or send it from a sandbox that has unrestricted network access.